Methods keep their structure and existing patterns stay valid when a Python project moves its Claude API client from the final 0.x release to the next major version. What disappears is the surface that had carried a deprecation for a long time, and call sites that use it must change. That narrow scope is intentional: `anthropic` Python SDK 1.x was meant to be a small step.